**Q: If I remember correctly, the Relativity plugin for Claude has dedicated tools for the job behind creating a workspace, beyond the create call itself. Am I remembering that right?**

Yes. Alongside `relone_create_workspace`, the Relativity plugin for Claude includes two tools for RelativityOne workspace creation jobs. One is `relone_get_workspace_create_job`, named for getting a creation job, and the other is `relone_wait_for_workspace_create_job`, named for waiting on one. On the plugin's Claude marketplace listing, the three appear one after another:

```
relone_create_workspace
relone_get_workspace_create_job
relone_wait_for_workspace_create_job
```

They are the only two of the plugin's 24 tools with "job" in their names.